**What's the subtlest shadow available to an MCP App in Claude, and what exactly does it resolve to?**

That would be `shadow-hairline`, one of the four shadow tokens that Claude's host client provides to MCP Apps as CSS custom properties. Its value is:

```css
0 1px 2px 0 rgba(0, 0, 0, 0.05)
```

It is one shadow layer only: no horizontal offset, a 1px vertical offset, a 2px blur, zero spread, and black at 0.05 alpha. The other three tokens, `shadow-sm`, `shadow-md`, and `shadow-lg`, each stack two layers at 0.1 alpha. In your stylesheet, reference the hairline token as `var(--shadow-hairline)`.